Tomasz, a graduate student, asks Claude to clear out old simulation output from his project. Before anything disappears, he wants to know which files are going and how much data they hold.

With the Blast Radius mod loaded in Claude Code, a delete command is held and measured first. For `rm -r`, `rm -f` and `rm -rf`, the mod's pane lists the files that would be deleted, along with their count and total size. It expands globs and `~`, so a wildcard pattern appears as the real files it matches.

If the cleanup uses `git clean` instead, Blast Radius shows the untracked paths that would be removed. It gets that list by running `git clean -n` with the same flags as the held command. Tomasz reads the list, then chooses Proceed to run the command or Cancel to refuse it.